**A dialog ignores the left arrow**

Sometimes a dialog holds focus in an attached Claude Code background session and pressing `←` doesn't get you out. Press `Ctrl+Z` in that case. It detaches without stopping the session, and its destination depends on how you came in: your shell if you entered with `claude attach`, or agent view (`claude agents`, in research preview) if you attached from a row. By contrast, `←` goes to agent view from either entry point.